**`profile_grant_blocked_by_session` and `kept_grants_in_use`**

These two errors are refusals from Anthropic Sandbox Runtime (srt) on Windows (alpha). While one of the user's sandbox sessions or commands is running, `grantWindowsProfileRead()` (`srt-win profile grant`), `srt-win profile forget` and uninstall write nothing and fail with `profile_grant_blocked_by_session` or `kept_grants_in_use`. Each refusal names the processes and says for each whether it is a session or command, holds a session grant or deny, or runs on a kept write root. The rule keeps a session's view of the profile fixed from start to end; close the sessions and run the operation again.